**Two launch-failure messages in the TypeScript Claude Agent SDK**

`Claude Code executable at <path> exists but failed to launch` tells you one of two things: the script at the configured path can't run, or the directory given in the `cwd` option doesn't exist. The TypeScript Claude Agent SDK has a sibling message for native binaries, `Claude Code native binary at <path> exists but failed to launch`. A third message, `Failed to spawn Claude Code process: <detail>`, is the general one, used for any launch failure that neither "exists but failed to launch" message covers.